# `anthropic.content.truncated` and the order content is dropped

`anthropic.content.truncated` flags a Claude OpenTelemetry span whose content exceeded the content limit (0.75 MB by default in Full content mode). The Anthropic SDK or the Claude API shortens the content and sets the attribute to `true`. What goes depends on the span type:

- Request spans give up the system prompt and the earliest messages first.
- Tool spans give up blocks from the end of the result.

Images and documents are represented in span content by their type alone.